A museum's audio-guide backend has services in Go and Java, both calling Claude. Their code is full of lines that set a mandatory field to the only value it could ever hold. After an upgrade, the types on those lines no longer exist, and the team worries that the request format changed.

It didn't. In the C#, Go, Java, PHP and Ruby SDK versions for Claude API version `2026-10-21`, a required field that can hold only one value is a constant. Earlier versions gave such a field its own enum type with a single member, and those types are gone. The JSON that the SDK sends and reads is the same.

The work is confined to code that names the removed types. In a Go SDK v2 request, for example, the developer deletes the line `Type: anthropic.BetaManagedAgentsTextBlockTypeText,`.